Every Claude Enterprise organization was included when programmatic member management opened in beta. Anthropic's Claude changelog dated the announcement July 14, 2026, and summarized it this way: "List and look up members, change roles, send invites, and manage groups by API. In beta for all Enterprise orgs." The interface that provides these operations is the Admin API.